Task 5 (Report Assembly) is the step of the initiating-coverage skill in which Claude writes and assembles the final equity research report. Its workflow, published in the equity-research plugin of Anthropic's financial-services GitHub repository, assigns word counts to two parts that Claude writes. Projection assumptions are to be detailed and run 2,000-3,000 words, covering the business product by product and region by region. Scenario analysis is to be comprehensive and run 1,500-2,000 words, with specific parameters for the Bull, Base and Bear cases.